`ZoomMtg.inMeetingServiceListener()` is how code subscribes to events in the Zoom Meeting SDK Web Client View. It takes an event name and a callback that receives `data`. The Zoom plugin's `zoom-meeting-sdk-web-client-view` skill lists four user events: `onUserJoin`, `onUserLeave`, `onUserUpdate` and `onUserIsInWaitingRoom`. The data delivered with `onUserJoin` includes `userId` and `userName`.

```javascript
ZoomMtg.inMeetingServiceListener('onUserJoin', (data) => {
  console.log('User joined:', data);
  // { userId, userName, ... }
});
```